A quote whose total was adjusted by hand stops agreeing with itself: the cost-basis sheet and the front page no longer reconcile, and this is the document an estimator has to defend in front of a manager. To avoid that, a changed parameter triggers a re-run of the buildup lines it affects, followed by a diff against the previous revision. The Claude for Manufacturing plugin gives Claude this instruction in its `quote-build` skill under the name "Re-derive, do not patch."